**Q: Does the analyzer agent in the skill-creator plugin always end by recommending fixes to my skill?**

No. The analyzer, defined in `agents/analyzer.md` of the skill-creator plugin in the anthropics/claude-plugins-official repository, works in two modes, and only one of them recommends changes. In post-hoc analysis, it runs after a blind comparator has picked a winner between the outputs of two skills. It reads both skills and both execution transcripts, then writes improvement suggestions for the skill that lost. In benchmark analysis, its purpose is to "surface patterns and anomalies" across multiple runs. There it writes observations about the results and is told not to suggest skill improvements.